**Q: I'm new to the Jasper plugin for Claude, and my manager asked me to look at the GEO side of it. Which of its tools should I be looking for?**

Look for the four tools whose names start with `get-jasper-geo-`. The Jasper plugin for Claude includes `get-jasper-geo-analyses`, `get-jasper-geo-run`, `get-jasper-geo-recommendations` and `get-jasper-geo-trends`. Together they make up a third of the plugin's 12 tools, and they are the last four shown on its Claude Marketplace page. One of them ends in the singular `run`, while the other three end in the plurals `analyses`, `recommendations` and `trends`. GEO also appears in the listing's description of the plugin, which mentions "agents for GEO and multi-language translation."